On Monday morning a product manager opens Claude Code to ask about tickets in the team's issue tracker. She checks `/mcp` first and sees an unfamiliar line beside the tracker's server, which makes her wonder whether it's broken:

```
cached 2h ago · connects on first use · 5 tools
```

Nothing needs fixing. The `cached` status means Claude Code loaded the server's tool list from its discovery cache, which was saved in a previous session. Those tools are available from her first message, and the server connects on first use.

The status can appear for a remote HTTP or SSE MCP (Model Context Protocol) server that she has used before. It shows in `/mcp`, including the server's menu there, and in the `/plugin` manager. Both the discovery cache and the `cached` status require Claude Code v2.1.221 or later.